Asking a Model Context Protocol (MCP) client for its roots, the directories or files that a server can operate on, needs no arguments. A server can send `{"id": "list-roots-example", "method": "roots/list"}`, and if it does include `params`, the only field defined there is an optional `_meta`. The type with this shape, deprecated as of protocol version 2026-07-28, is `ListRootsRequest`:

```typescript
interface ListRootsRequest {
  method: "roots/list";
  params?: { _meta?: MetaObject };
}
```